**I know a Claude Managed Agents session budget can't come back once removed. Same trap if I clear the budget on a scheduled deployment?**

No, the two have different update rules. A scheduled deployment can carry a budget of its own, and that budget is copied onto each session the deployment fires, giving every such session a spend cap. On the deployment, the budget is clearable and re-addable: you can take it off and put it back later.

Your understanding of individual sessions is correct. A session's budget can only be set at creation, adding one afterward returns a 400, and removing it with `budget: null` is one-way. The freedom to clear and restore belongs to the deployment's budget.